**Q: How do I restrict the Claude for Government Compliance API to a time window? My timestamps carry offsets like `+02:00`, and I assemble the URL as a plain string.**

Use `since` (or `created_at.gte`) for the earliest event time and `until` (or `created_at.lte`) for the latest. Both are optional, and each takes an RFC 3339 timestamp or epoch seconds. If your collector needs exclusive bounds, the API also accepts `created_at.gt` and `created_at.lt`.

Because you build the URL yourself, write the `+` in an offset as `%2B`:

```http
GET https://<claude-for-government-host>/gateway-api/v1/compliance/activities?since=2026-07-01T00:00:00%2B02:00&until=2026-07-02T00:00:00%2B02:00
x-api-key: <your-compliance-api-key>
```

Whatever window you request, the API serves only the most recent 30 days of activity.